At a game studio, the writing agent saved an unannounced plot twist into its long-term notes. The note has since been edited, but a producer browsing the history finds the spoiler in an earlier revision. When he tries to scrub that revision, Google Cloud answers with HTTP 403.

The studio uses Claude Models on Google Cloud (Anthropic managed), where the notes live in a memory store and earlier revisions are memory versions. The operation the producer wants is redaction:

```
POST /v1/memory_stores/{memory_store_id}/memory_versions/{memory_version_id}/redact
```

This route is authorized by the IAM permission `memoryStores.update`, the same one that creates, changes and deletes memories. The producer holds `roles/claude.viewer`, which lets him read the version history but lacks `memoryStores.update`. Someone with `roles/claude.user` or `roles/claude.admin` can make the call, or the producer can be granted `roles/claude.user` on the Google Cloud project.